# Case study: a weather bot that talks to two services

A small bot fetches forecasts from a weather service with `httpx` and asks Claude to summarize them through the `anthropic` Python SDK. On 0.x, one `import httpx` served both jobs. The team then upgraded to 1.x, whose HTTP layer is `httpx2`, a maintained fork of `httpx`.

The first failure came at startup. The bot passed an `httpx.Client` as `http_client=`, and 1.x raises `TypeError` at construction when that argument is an old-`httpx` client. The rule reaches further than clients: `Timeout`, `Limits`, `HTTPTransport(...)`, `AsyncHTTPTransport`, `MockTransport`, `Client` and `AsyncClient` must all come from `httpx2` when they are passed to the SDK.

Had the module used `httpx` only for Claude, `import httpx2 as httpx` would have been the entire edit. Because the forecast calls still use `httpx`, the module imports both and changes only what goes to the SDK:

```python
import httpx
import httpx2
from anthropic import Anthropic

weather = httpx.Client()                           # other service
claude = Anthropic(http_client=httpx2.Client())    # SDK-bound
```

A second problem sat in another file, where a logging wrapper around the Claude client's transport delegated to an inner `httpx.HTTPTransport()`. A wrapper whose inner transport is still old `httpx` delivers `httpx.Response` objects to the SDK, so the team changed the inner one to `httpx2.HTTPTransport()` as well.

Both libraries ended up in the bot's declared dependencies. `httpx2` is installed transitively with `anthropic`, but the bot imports it directly, and direct imports should be declared. `httpx` stayed because the forecast calls need it; without a non-SDK use it would have been removed.